Outlier diagnosis is the first step when the complaint about a Claude API application concerns a few unusually slow tasks. It means finding out why those particular tasks are slow before choosing any change. The reason is that the typical wait and the slow tail, the slowest end of the workload, respond to different latency levers. A fix chosen for the typical case may be aimed at the wrong problem.